# Decision guide: getting a plugin to the people who need it in Cowork

A Cowork plugin is a package that can add skills, MCP connectors, subagents, commands, or hooks in one step. Plugins reach Cowork from the marketplace, from an organization, or from an uploaded file, and the right route depends on the audience.

**You have the plugin package as a file.** Upload it. On the Plugins page (**Customize > Plugins**), select the upload option and choose the package. Check for symbolic links first: in an uploaded plugin or skill they're refused or left out, so pack the actual files that the links point to.

**You want to share plugins without publishing to the public catalog.** Put the plugin packages in a Git repository and use the repository as a marketplace. For a marketplace you add yourself, Cowork supports GitHub repositories, including GitHub Enterprise. Repositories on GitLab and Bitbucket also work when they're public.

**Everyone in a Team or Enterprise organization should get the repository's plugins.** Adding the repository as your own marketplace isn't the route for this. An Owner syncs the repository from organization settings instead.

**Everyone must have a particular plugin.** Administrators on Team and Enterprise plans can require it. A required plugin installs automatically, displays **This plugin is required by your organization**, and can't be removed by members.

| Need | Route |
| - | - |
| Install from a package file | Upload option on the Plugins page |
| Share without publishing | Git repository as a marketplace |
| Distribute organization-wide (Team, Enterprise) | Owner syncs from organization settings |
| Make it mandatory (Team, Enterprise) | Administrator requires the plugin |